Zero data retention (ZDR) eligibility extends to async tools on the Claude Messages API, the feature that lets a slow tool call stay open until the application sends its result. Two qualifications come with it. Restrictions apply to Covered Models, and a message thread isn't ZDR eligible. When no message thread is involved, async tools add no storage of their own. That matches how the feature works: the API reads a call's state only from the conversation, while the application keeps track of which calls are running.